**Q: I've evaluated plenty of vendor security platforms over the years. What does Anthropic say its in-house CLUE can do that an outside product can't?**

Anthropic names internal context as the real differentiator of CLUE (Claude Looks Up Evidence), its in-house detection and response platform. CLUE connects directly to Anthropic's systems via tools, which gives Claude institutional knowledge that Anthropic says external security platforms would never be able to access. When an alert fires, Claude can check Slack to see whether the team discussed planned maintenance. It can query the data warehouse to understand baseline behavior. It can also examine code repositories to understand what a service actually does.